Nadia in finance assigns each Claude project to a budget line using labels that teams attach to their projects. Her spreadsheet import marks any project with no labels as "unassigned" and emails the owner a reminder.

The labels reach her through the Claude Compliance API. "Get project details", `GET /v1/compliance/apps/projects/{project_id}`, returns a `tags` field that maps the text of each tag key to the text of its value:

```json
"tags": {
  "cost_code": "CC-100"
}
```

Here the key is `cost_code` and its value is `CC-100`. Her reminder rule has a gap, though. The map also comes back empty when tags aren't served for the project, so an empty `tags` does not always mean that the project has none. Her import should record an empty map as "unknown".